Resolving a row 10 placeholder in the Compliance API's daily Security posture check takes two runs in a row that do not show the attestation. (This placeholder stands in for the missing activity behind an attestation the endpoint showed.) Flag the resolution for review, with three exceptions: a newer stored activity explains it, an unresolved row 10 mismatch for the control explains it, or both runs show `descriptive`. A run that failed to read the organization, or that shows `not_evaluated`, is neutral: it does not count as one of the two and does not restart them.